# Comparison: per-item objects and breakdown objects in the Claude Analytics API

Two pairs of object types in the Claude API's organization Analytics reference follow a similar pattern. One object in each pair describes a single item, and the other gives a breakdown across several items.

| Pair | Single-item object | Breakdown object |
|---|---|---|
| Office Agent skill activity | `AnalyticsSkillOfficeProductMetrics` | `AnalyticsSkillOfficeMetrics` |
| Claude Code tool proposals | `AnalyticsToolActionCounts` | `AnalyticsToolActions` |

The Office pair concerns one skill on a given day. `AnalyticsSkillOfficeMetrics` carries that skill's Office Agent activity metrics broken out by Office product. `AnalyticsSkillOfficeProductMetrics` is narrower and carries the skill's Office Agent activity metrics within one Office product. The word `Product` in the name marks the version limited to a single product.

The tool pair concerns proposals made in Claude Code. `AnalyticsToolActionCounts` covers a single Claude Code tool type and has two numeric fields: `accepted_count`, the number of tool proposals accepted, and `rejected_count`, the number of tool proposals rejected. `AnalyticsToolActions` reports those accepted and rejected counts tool by tool for Claude Code's file modification tools.

The pairs differ in the product they measure and in how they are divided. The first measures Office Agent activity and divides it by Office product, while the second measures Claude Code proposals and divides them by tool.

Skill usage has its own endpoint, Get Skill Usage, which returns per-skill usage for a given day with cursor-based pagination:

```
GET /v1/organizations/analytics/skills
```